A product manager trying Anthropic's Agent SDK workshop demo turned on the helper agents, asked for a one-company briefing and saw little change from the run with plain tools. He is ready to report that delegation isn't worth it.

That result is expected. Sub-agents in the Claude Agent SDK for Python, workers that the main agent invokes through the `Task` tool, may not make a dramatic difference on a simple request. The gain appears on complex ones. With `ENABLE_TOOLS` and `ENABLE_SUBAGENTS` both `True` in `config.py`, he can run `./workshop demo` and ask: "compare Tinplate and Bucklefern Commerce Holdings on product velocity and financial health."

For that request the main agent, which runs `claude-sonnet-4-6` in the demo, can spawn parallel researchers, one per company, and synthesize their findings without drowning in raw search results.